**Claude for M365: backup and sync**

Claude for M365 has no Anthropic-side backup for what it stores on a device, which covers chat history, uploaded skills, connector registrations, and sign-in credentials. The add-in also does not sync this data between devices or between browsers. One exception exists: a skill that a user saves to their Claude account does sync.